**What two values does a session need before it can start?**

*Stack's up, agent's created. Self-hosted Claude Managed Agents on Compose. Which inputs am I still missing, and where do they come from?*

You need the agent's ID and an environment's ID. Both can be looked up by name with the `ant` CLI. The quickstart's agent is called `Quickstart agent`, and the Compose stack names its environment `compose-sandbox`:

```bash
AGENT_ID=$(ant beta:agents list --format raw \
  --transform 'data.#(name=="Quickstart agent").id' --raw-output)
ENVIRONMENT_ID=$(ant beta:environments list --format raw \
  --transform 'data.#(name=="compose-sandbox").id' --raw-output)
```

Run these where `ANTHROPIC_BASE_URL` and `ANTHROPIC_API_KEY` are set for your server, since without them `ant` calls the hosted service. Both variables then go to `ant beta:sessions create`.